Before a sales call, a rep usually wants background on the account, some knowledge of who will attend, and a plan for the conversation. Claude Cowork covers all three, delivering account context, attendee research and a suggested agenda through the `/call-prep` skill. The skill comes with the Sales plugin, which might not yet be offered to users whose admin manages plugins.